**Q: I work in the terminal most of the day. Do I set up the Medidata connector from scratch inside Claude Code?**

No, setup starts in Claude, and Claude Code then uses that connection. First connect Medidata in Claude; as an individual user, go to Settings > Connectors, find Medidata, click Connect, and follow the authentication instructions.

Next, sign in to Claude Code with the same Claude account you used for the connection. If Claude Code is signed in to a different account, switch with this command:

```
/login
```

After that, restart Claude Code. To confirm the result, run `/mcp` and look for the Medidata connector in the claude.ai section of the list.